The owner of an online pottery shop has Claude turn rough notes into product blurbs. Her developer has written paragraphs about tone ("warm, brief, not salesy"), and the results still miss the length and voice she has in mind. She recognizes a good blurb at once but cannot define one.

Output quality here depends on seeing examples, which is the case for the examples pattern in Agent Skills. A Skill is a set of instructions in a `SKILL.md` file that Claude loads when relevant, and this pattern adds input/output pairs to it, just as in regular prompting. Each pair would show the raw notes labeled "Input:" and an approved blurb labeled "Output:". Examples convey the desired style and level of detail to Claude more clearly than descriptions alone, so the developer collects several blurbs that the owner likes and pairs them with their notes.